An author with a complete API manual might worry that packaging all of it will eat into Claude's context window. On Claude Platform the manual can sit on the filesystem in full, and tokens are spent only at the point where Claude opens a file. The same holds for a big dataset or a long run of worked examples. This is why Agent Skills, which are directories of expertise that Claude loads on demand, place no practical ceiling on bundled content: material that goes unused adds nothing to context.